Facebook Ads by Markifact carries the Verified developer tier in the Claude marketplace. The marketplace defines the tier this way: "Verified plugins come from developers whose identity Anthropic has verified." The developer shown as the maker of this plugin, which is used to create, manage and report on Facebook Ads in Claude, is Markifact.